**What's the way to turn MCP off in Claude Code across our machines?**

Deploy a `managed-mcp.json`, the administrator-controlled MCP configuration file, with no servers in its map:

```json
{
  "mcpServers": {}
}
```

This blocks all MCP servers apart from those that still load under exclusive control, such as in-process servers registered by the app that started the session, like the VS Code extension's own server.

Two effects follow. Running `claude mcp add` fails with `Cannot add MCP server: enterprise MCP configuration is active and has exclusive control over MCP servers`. Servers that people had already configured in Claude Code stop loading by each user's next session.